**Switching Claude Code to a model ID your region offers**

To move Claude Code on Amazon Bedrock onto a valid model ID, first learn what your region provides by running `aws bedrock list-inference-profiles --region your-region`. Your credentials must include `bedrock:ListInferenceProfiles` for that command to work. Pick an ID from the output and put it in place of the rejected one, in the pinned model variables or wherever the model is set. This procedure resolves the error `The provided model identifier is invalid`.